The `files-api-2025-04-14` beta header changes how the Claude Files API paginates file lists. With it, the list response is `{ data, has_more, first_id, last_id }` and the cursors are `before_id` and `after_id`. Without it, the response is `{ data, next_page }`, and you pass `next_page` back as the `page` query parameter, or send up to 100 `ids[]`. A request with no beta header gets a 400 error for `before_id` and `after_id`. To migrate, replace those loops with the `page`/`next_page` cursor or the SDK auto-pagination helpers.